**API keys and fixed credentials in Claude custom connectors**

An API key is one of the credentials that a Claude custom connector can use to reach a service. A custom connector links Claude to a remote MCP (Model Context Protocol) server, and signing in usually happens through OAuth. Some connectors use an API key or another fixed credential in place of OAuth, and some use it in addition to OAuth. The values entered are stored encrypted, like other connector credentials.